**Q: I've never built a Zoom meeting bot. What does the whole program look like from start to finish?**

The Zoom plugin in the partner-built section of anthropics/knowledge-work-plugins has a Meeting SDK Bot (Linux) guide with a complete resilient bot written in C++. Its `main()` runs eight steps:

1. Load the configuration.
2. Initialize the Meeting SDK.
3. Authenticate the SDK with a JWT.
4. Fetch the meeting info and an OBF token from the REST API. OBF means the bot joins "on behalf of" a user.
5. Join the meeting, retrying as needed.
6. Let SDK callbacks handle `StartRawRecording`, subscribing to media and reconnection.
7. Call `bot.runEventLoop()` to keep running until the meeting ends.
8. Clean up.

Step 6 has no code of its own in `main()`, because the SDK callbacks do that work.